# Worked Example: A Hookify Rule for `rm -rf`

A user of the hookify plugin for Claude Code types:

```
/hookify Don't use rm -rf without asking me first
```

Because an argument is present, the `/hookify` command has Claude take it as the user's specific instruction. Claude also checks the last 10-15 user messages for context and for examples of the behavior.

**Naming the rule.** Hookify rule names are written in kebab-case, describe the behavior and begin with an action verb: block, warn, prevent or require. This user wants only a warning, so `warn-dangerous-rm` fits. Rule files follow the form `.claude/hookify.{rule-name}.local.md`.

**Writing the rule.**

```markdown
---
name: warn-dangerous-rm
enabled: true
event: bash
pattern: rm\s+-rf
action: warn
---

You requested to be warned before using rm -rf.
Please verify the path is correct.
```

The YAML frontmatter holds five fields. `name` identifies the rule and `enabled: true` turns it on. `event` takes one of `bash`, `file`, `stop`, `prompt` or `all`, and `pattern` is a regex. `action` is either `warn`, the default, which shows the message and allows the operation, or `block`, which prevents the operation or stops the session. The text under the frontmatter is the message shown to Claude when the rule triggers.

**Saving the rule.** The file belongs in the `.claude/` folder of the current working directory, where Claude Code was started, and never in the plugin directory. If that folder is missing, Claude runs `mkdir -p .claude` first and then saves the file with the Write tool, using a relative path.